**"Helper for moves" is not enough to go on**

A moving company's assistant has a carefully written package for estimating truck size, summarized at the top as "Helper for moves." The developer is reviewing it before launch and wonders whether that one line matters.

In Agent Skills it is the deciding line. The `description` in a Skill's YAML frontmatter is what Claude matches a request against when determining whether to trigger the Skill. It must say both what the Skill does and when to use it, and "Helper for moves" does neither. A rewrite covers both halves:

```yaml
---
name: truck-sizing
description: Estimate truck size and crew count from a room-by-room inventory. Use when the user asks for a moving estimate or mentions trucks, boxes or inventory lists.
---
```

The detailed instructions in the `SKILL.md` body load only after the Skill is triggered, so they cannot make up for a vague description.